**What `end_turn` proves once every run is closed**

`end_turn` is a `stop_reason` carried by `session.status_idle` in Claude Managed Agents (beta). When a dynamic workflow run ends, the server gives the agent an ending notice, and the session holds back any `end_turn` idle until the agent has read it. The first such idle to arrive with no run open therefore marks the work as finished. One exception applies: an idle brought on by the client's own request, an interrupt for example, is not counted.